**Our slide deck projects big savings from sending only hard prompts to the larger Claude model. How solid is a projection like that?**

It depends on two things. First, check which traffic the estimate used. What you describe is a difficulty router, and its savings exist only on the full distribution of requests, easy and hard together. A cost-reduction search therefore has to price the router on the full traffic frame.

Second, check whether anyone has tested the predictor, the component that decides which requests are hard. Until that test has been run, the savings are paper-only, even when the arithmetic used the full frame. Label the slide's number as a paper estimate until you have both full-traffic pricing and a tested predictor.